**I've got an angry customer and I keep rewriting my reply. Can Anthropic's Customer Support plugin write something that fits the situation?**

Yes, that is the job of `/draft-response`. The command drafts a professional, customer-facing response tailored to three things: the situation, its urgency and the communication channel.

An illustrative example in the plugin's README is close to your case:

```
/draft-response Customer escalation — their integration
has been down for 2 days and they're frustrated
```

There, Claude generates an empathetic, professional response that acknowledges the frustration, takes ownership, gives a clear action plan with a timeline and offers a call.